**Q: I'm building a generalist assistant with the Claude Agent SDK in Python. Can it hand off certain jobs, like financial analysis, to a more focused helper instead of doing everything itself?**

It can, through the Agent tool. That tool lets your main agent delegate specialized work to subagents. A subagent is a separate agent that has its own instructions, its own tools and its own expertise.

The Claude Cookbook's chief of staff example works this way: a main agent acting as chief of staff for a startup passes financial questions to a subagent called `financial-analyst`. To give your main agent the ability to delegate, add `"Agent"` to `allowed_tools` in `ClaudeAgentOptions`, and define each subagent in a markdown file under `.claude/agents/`. Before claude-agent-sdk 0.2 this tool was named `Task`, and that old name is still accepted.